# ZoomInfo in the Claude Marketplace: What the Connector Provides

ZoomInfo has a listing in the Claude marketplace that brings its verified business-to-business (B2B) company and professional intelligence into Claude conversations. The listing names four jobs for the connector: finding prospects, researching accounts, enriching buyers with verified B2B data, and acting on intent signals.

Search is the starting point. By ZoomInfo's own count on the listing, users can query 100M+ companies and 500M+ professionals in natural language. The same connector tracks job changes and employment history for professionals.

Enrichment means adding details to a contact or company record. ZoomInfo's listing says the connector enriches contacts and companies with 300+ data points. It names verified work emails, direct dials, firmographics (descriptive facts about a company), technographics (facts about the technology a company uses) and org structure among them. The listing also says the connector supports lead generation and the building of targeted prospect and account lists.

The listing presents a further layer under the line "Go beyond static data." The connector surfaces four kinds of timely information:

- buying intent signals
- funding events
- hiring trends
- executive-change scoops

According to ZoomInfo, these show which accounts are "in market right now." Search and enrichment describe who the companies and people are, while the signals are the part that ZoomInfo ties to timing.